A 429 `rate_limit_error` from the Claude API can mean that a rate limit was hit or that the monthly spend cap was reached. Status and type are identical for the two, so neither one settles the question. On the Messages API, code can look inside the `error` object of the response for an extra member that the spend-cap case includes:

```json
"details": { "error_code": "enforced_spend_limit_reached" }
```

The spend cap is the cause when `error.details.error_code` equals `enforced_spend_limit_reached`.